A contract cannot be reviewed against a playbook that has not yet been learned. For that reason, Anthropic's Commercial Counsel plugin has Claude halt a contract review when `~/.claude/plugins/config/claude-for-legal/commercial-legal/CLAUDE.md` still contains placeholders, and ask the user to run `/commercial-legal:cold-start-interview` beforehand. That interview is how the plugin learns the team's playbook. Loading the file and checking it for placeholders is step one of the `/commercial-legal:review` skill.